# How to keep a small terminal in view in the Claude Desktop Code tab

These steps put a compact terminal next to your conversation with Claude Code in the **Code** tab of Claude Desktop. You need v4.0.0 or later for the **Minimize** button, or v5.11492.0 or later if you use a third-party provider.

1. **Open the integrated terminal.** Select **Terminal**, or press Ctrl+\` on macOS or Windows. It starts in the session's working directory, so a command such as `npm test` runs against the files Claude is editing. For another tab, click **+** above the terminal, and choose **Terminal** if a menu opens.
2. **Shrink it.** Click **Minimize** in the pane's header. The Browser, the iOS Simulator, and side chats have the same button, although the Browser pane has none in a cloud session.
3. **Find where it landed.** A minimized pane may dock in the session details panel, the set of cards beside the chat. There it sits under the cards and can't be moved or resized.
4. **Float it if you want control.** Hide the panel and the pane floats over the chat. Click **Hide session rail** in the session's title bar or under **View options** in the bar's **⋯** menu. If the title bar offers **Activity panel** instead, click that. **Show session rail** or **Activity panel** brings the panel back, including when it disappears because a mod's backdrop shows.
5. **Position it.** Hover over the floating pane to reveal its header, then drag the header to a different corner. Resize by dragging the pane's corner that is closest to the center of the chat.
6. **Finish.** **Expand** in the minimized header returns the full pane, and the close button next to it closes the pane.